`windows.backend` selects the Windows sandbox backend in the Anthropic Sandbox Runtime (srt). It accepts `'mxc'` or `'srt-win'` and defaults to `'srt-win'`. Like every Windows-only setting it lives under `windows`, while the cross-platform `filesystem` and `network` blocks apply on Windows as well. When `'mxc'` cannot run the configuration on the host, `initialize()` throws a `WindowsSandboxError` with code `backend_unsupported`. Nothing falls back from one backend to the other, so the caller decides what to try next.

```json
{ "windows": { "backend": "mxc" } }
```